**Scoped names for plugin subagents in the Claude Code typeahead**

A scoped name is how a subagent from an enabled Claude Code plugin is listed in the @-mention typeahead, the picker that opens when you type `@`. It puts the plugin name in front of the agent name, as in `my-plugin:code-reviewer`. When the plugin organizes its agents into subfolders, the subfolder becomes part of the scoped name, which gives entries such as `my-plugin:review:security`.